A parent-organization Compliance Access Key is a credential for Claude's Compliance API that can access every organization under a Claude Enterprise parent organization, the entity that centralizes identity, SSO, and SCIM for its linked organizations. A single-organization key is narrower and can access only its own organization. The two are made differently. The regular claude.ai key-creation steps produce a key for one organization, and a key for the parent follows the Centralized Management procedure instead. Coverage is set when the key is created.